`event_delta` and its companion `event_start` are exceptions to the event naming of Claude Managed Agents. They belong to live previews, which stream assistant text during generation, and theirs are the only event names that do not fit the `{domain}.{action}` convention seen in `agent.message` or `session.status_idle`. Both are also stream-only. They are delivered over a live Server-Sent Events connection, and a call to `GET /v1/sessions/{id}/events` never returns either one.